**We copied my Claude Desktop data to a new laptop, and a scheduled task fired right after I opened the app. I'm also keeping the old laptop around for a while. Anything to worry about?**

That early run is likely expected. After a copy of Claude Desktop on third-party (3P) data, a scheduled task that recently missed its run executes once, shortly after the app launches on the new device.

The old laptop does need attention. While it remains in use, each scheduled task that is enabled there runs on both machines. Either retire the old device or open Claude Desktop on it and switch its scheduled tasks off.